Checking once per tool is not enough for custom tools in Claude Managed Agents (beta). Every single call carries its own outcome, and the application that runs the tool has to read it ahead of execution, then respond to whichever of `allow`, `ask` or `deny` it finds. A Go or C# developer reads that outcome from `EvaluatedPermission`, a PHP or Java developer reads it from `evaluatedPermission`, and in the API the field is called `evaluated_permission`.